An engineering lead has an hour before a team demo and wants a complete agent cluster running on her workstation without applying configuration files one by one.

The Kubernetes tier of the Claude Agent SDK hosting cookbook (anthropics/claude-cookbooks) includes a local quickstart built on kind, which runs a Kubernetes cluster in Docker:

```bash
cd hosting/kubernetes
export ANTHROPIC_API_KEY=sk-ant-...
./kind-quickstart.sh
```

The script builds the three images, loads them into a local `kind` cluster, applies every manifest, and port-forwards the gateway to `localhost:8080`. It also generates bearer tokens for two demo tenants, `alice` and `bob`, and prints them at the end. Because the gateway requires a token on session requests, she exports the one she wants to use:

```bash
export ALICE_TOKEN=...   # printed by kind-quickstart.sh
export BOB_TOKEN=...
```